**Upgraded `anthropic` to 1.1.0: can I delete my pause-handling code?**

*Our Python wrapper around the Claude API tool runner has custom logic for `pause_turn`, plus a branch that treats a cut-off text reply as a crash. Still needed?*

From version 1.1.0 of the `anthropic` package, the beta tool runner (`client.beta.messages.tool_runner(...)`) resumes `pause_turn` by itself. That stop reason appears when a server-side tool hits its iteration limit. Your resume logic can go, provided every environment runs 1.1.0 or later; earlier releases need separate handling for paused turns.

The crash branch has nothing to catch. A truncated text answer is simply the runner's final message. A hand-written streaming loop is different: on `pause_turn` it still appends the assistant turn and re-sends the request itself.